**What happens to our users' Claude requests if my security server crashes or is just slow? Does everything get blocked automatically?**

Blocking isn't automatic; the outcome is your organization's choice. Inference hooks, available to Claude Enterprise organizations, have a failure handling setting for cases where the AI security server (your HTTPS service that returns allow or deny verdicts) gives no usable answer. It applies in three situations: the server can't be reached, it returns an error, or it fails to answer within the verdict timeout, which is 5 seconds by default.

The setting has two options. One blocks the request. The other lets the request continue without inspection, so inference runs even though your server never approved it.